Hiroshi's agency prefers its own wording at the bottom of commits made with AI help, and he has been amending each commit by hand to swap out the line that Claude Code adds.

The setting `attribution.commit` does this for him. It is a string, allowed in any Claude Code settings file, that holds the attribution text added to git commits, trailers included. This value replaces the default trailer with a custom line and a custom `Co-Authored-By` trailer:

```json
{
  "attribution": {
    "commit": "Generated with AI\n\nCo-Authored-By: AI <ai@example.com>"
  }
}
```

An empty string hides commit attribution. Once `commit` is set, Claude Code ignores the deprecated `includeCoAuthoredBy` setting and uses its default pull request text if `pr` is unset. Claude is told that Hiroshi's own attribution instructions, such as a CLAUDE.md rule, take precedence unless the line comes from managed settings.